Priya covers a long list of retail stocks and keeps getting caught off guard. An earnings report lands on the same morning as a product launch, and she finds out too late which one deserved her time. She wants one place that shows what is coming for every company she follows.

The catalyst-calendar skill is built for this job. It belongs to the equity-research vertical plugin in Anthropic's GitHub repository anthropics/financial-services. A catalyst is a scheduled or expected event that could move a stock, and a coverage universe is the set of companies being tracked. The skill builds and maintains a calendar of upcoming catalysts across that universe: earnings dates, conferences, product launches, regulatory decisions and macro events. Its stated purpose is to help prioritize attention and position ahead of events, so Priya can see the dates early enough to prepare.